The `availableModels` allowlist from Claude Code server-managed settings doesn't apply to Claude Tag on the Team plan or in some Enterprise organizations. In those organizations, Claude offers the organization's full Claude Tag model list in Slack, both when someone asks it to switch models and in the model selector for direct messages. Sessions start on the scope's **Model** setting with no check of that model against the allowlist. The **Model** picker in admin settings still lists only allowed models.